Two scopes govern the Claude Tag API (beta, Claude Enterprise organizations only): `read:claude_tag` for reading and `write:claude_tag` for making changes. The second one needs tight control. An Enterprise Admin API key that carries it can add allow entries, which let Claude's network requests reach new hosts. It can also delete block entries, which refuse requests to a host, no matter who added them. Read-only entries are the exception, since the API can't delete those. Both actions can widen Claude's network access, so limit who holds such a key.